A product designer wants to try several wall thicknesses and rib counts on a part. His notes say only "thicker walls, more ribs", and a colleague points out that nobody could tell from this what was actually explored.

In Anthropic's claude-for-manufacturing plugin, the place to state it is `parameters_varied`, a required header field of the variant manifest. The manifest is the record of design variants that `design-space-explore` emits and `trade-study-report` consumes. The field is a list of objects, and each object gives a parameter's name, its unit, its range, and a step or sampling strategy. The contract's worked example has two entries:

```yaml
parameters_varied:
  - { name: wall_thickness, unit: mm, range: [3.0, 5.0], step: 0.5 }
  - { name: rib_count, unit: count, range: [2, 4], step: 1 }
```

The list also shapes the rest of the manifest, because every variant row's `parameter_values` holds one entry per parameter named here.